**Q: I figured I could page through Claude Tag Bundles with `page=2`, `page=3` and so on. Is that how it works?**

No, `page` is not a page number here. The Claude API's beta List Bundles endpoint (`GET /v1/organizations/claude_tag/bundles`) uses cursor pagination. The optional `page` query parameter takes an opaque string, meaning a value you pass back as you received it without building or interpreting it yourself. That string comes from the `next_page` field of the previous response.

Make the first request without `page`, read `next_page` from the result, and send it on the next call:

```
GET /v1/organizations/claude_tag/bundles?page=<next_page value from the previous response>
```

Repeat until `next_page` comes back null, which marks the last page.